**Rescuing a Claude API status code in Ruby**

To handle a particular HTTP error status from the Claude API in Ruby, rescue the class that the Anthropic Ruby SDK assigns to it:

| Status | Class |
| --- | --- |
| 400 | `BadRequestError` |
| 401 | `AuthenticationError` |
| 403 | `PermissionDeniedError` |
| 404 | `NotFoundError` |
| 409 | `ConflictError` |
| 413 | `ContentTooLargeError` |
| 422 | `UnprocessableEntityError` |
| 429 | `RateLimitError` |
| 504 | `GatewayTimeoutError` |
| 529 | `OverloadedError` |
| All 5xx, such as 500, 504 and 529 | `InternalServerError` |

Prefix each name with its module, `Anthropic::Errors`, as in `Anthropic::Errors::NotFoundError`.